Grant writers at a museum use Cowork to read budget notes and generate draft proposals. A developer who is building a draft finder searches only the assistant's replies and misses nearly every proposal and file name.

In Compliance API session transcripts for Claude Enterprise, that material lives in the tool calls. File names and text file contents appear through tool-call inputs and outputs, and generated artifact content appears inside tool-call inputs. The finder should read each `tool_use` input and each `text` entry in a `tool_result`, both truncated to 10,000 bytes by default.

Skill content needs care. It appears in remote (cloud) transcripts. In local transcripts, from users' machines, it appears when the client sends it as message content, and it is not distinguished from other user text. Some apparent writer input may therefore be skill content.